# Decision Guide: `form_input` or `file_upload` in the Claude API's Beta Browser Toolset

Two actions in the Claude API's beta browser toolset set the value of a page element. The kind of element determines which one applies.

**Is the element a file input?** The matching action is `file_upload`, represented by `BetaBrowserFileUploadToolUseBlock` with an input of type `BetaBrowserFileUploadInput`. It sets a file-input element's value to one or more files. At least one of `paths` or `document_ids` is required. `paths` lists file paths on the browser executor's filesystem, and `document_ids` refers to files the harness has staged, for deployments where the browser executor cannot read the caller's filesystem.

**Is the element an input, textarea, select or checkbox?** The matching action is `form_input`, whose input type is `BetaBrowserFormInputInput`. Its fields are `target`, `value` and an optional `tab_id`. The `value` is a `BetaBrowserFormInputValue`, meaning a string, number or boolean, and two element types have specific guidance:

- A checkbox takes a boolean.
- A select takes an option value or text.

**How is the element identified?** Both actions target an element reference, expressed as a `BetaBrowserRefTarget`:

```json
{ "type": "ref", "ref": "ref_7" }
```

The `ref` string comes from a prior `read_page` or `find` result, and "ref_7" is an example of its form.

**Is the reference still good?** Two limits apply. Each reference is scoped to the tab that produced it. Navigation or a major re-render makes it stale.